The Intuit QuickBooks plugin in Claude lets users do four things with their QuickBooks data. They can categorize QuickBooks transactions. They can match those transactions to invoices and bills. They can reconcile accounts against bank statements. They can also pull profit and loss or cash flow. Anthropic listed these capabilities in the Claude changelog entry announcing the plugin.